**Message ID logging as support for Safety Case investigations**

Message ID logging in your own systems supports the investigation of a flagged message in two situations. The first is a Safety Cases API message read that returns no content. The second is a message that you can't read through the API and that has no Transcript. In both, your own logs are what you use to investigate.